**`pending_share_revoked` (Compliance API activity)**

`pending_share_revoked` appears in the Claude API's compliance activity feed, `GET /v1/compliance/activities`, when a pending share of a project or skill was revoked before the invitee joined the organization. A pending share is one made for an email address that isn't yet a member. The activity includes `invitee_email` (the address the share had been created for), `resource_id` (the resource's tagged ID) and `resource_type`. It has no `role` field, which distinguishes its shape from that of `pending_share_created`.